**Q: I do the billing for a small studio. Someone told me the Harvest plugin for Claude has tools for expenses as well as invoices. True?**

That's true; it lists four tools for each. The Harvest plugin for Claude has the invoice tools `create_invoice`, `create_invoice_from_tracked_time`, `get_invoice` and `list_invoices`. For expenses, it lists `create_expense`, `get_expense`, `list_expenses` and `list_expense_categories`. Two of the invoice tools are creation tools, and one of them, `create_invoice_from_tracked_time`, is named for invoicing tracked time. What you can see or change with any of these tools depends on your own Harvest role and permissions, because the plugin acts as the signed-in person.